**I'm new to legal AI tools. If I have a huge pile of case materials, can Harvey really answer questions across all of it, and how would I check its answers?**

According to Harvey's Claude Marketplace listing, yes. Harvey, a legal AI platform powered by Claude, has a document analysis feature that lets you upload contracts, filings, or case materials and then ask questions across thousands of documents at once. The listing says Harvey reads across the whole set and answers what you asked. On checking, it says Harvey "shows exactly where in the documents it found support," so each answer points you back to the passages it rests on, and you can open those places in your own files and read them yourself.